**Where's the off switch for LocalDNS on AKS? I need it disabled for self-hosted Claude Managed Agents and can't find a chart value.**

It's set on the AKS node pool through a JSON file. LocalDNS is the DNS proxy on each node, and sandboxes in `closed` or `gateway` egress mode don't start if they can reach it. Save Microsoft's LocalDNS configuration template as `localdns.json` and set its top-level `mode` to `Disabled`. New pools take `--localdns-config ./localdns.json` in `az aks nodepool add`.

For an existing pool, update it if the test in the release archive's documentation shows that LocalDNS is on:

```bash
az aks nodepool update --resource-group my-group --cluster-name my-cluster --name mypool \
  --localdns-config ./localdns.json
```

This reimages the nodes. Running commands stop, while `/workspace` files are kept.